**A slow setup script doesn't hold up `/add-dir`**

Running `/add-dir` in Claude Code finishes right away, even when a hook then spends minutes installing dependencies in the new repository. That hook executes in the background and by default times out after 600 seconds. Because the directory is in place before the handler starts, nothing the handler returns can reject it, and a `continue` value in its JSON is ignored. An SDK client's `register_repo_root` request behaves the same way. The event with this non-blocking behavior is `DirectoryAdded`.